Fetching only the current DeFi positions of a TRES Finance wallet calls for the GraphQL query `getStatelessWalletsPositions`. The alternative, asking `internalAccount` for its `positions` sub-field, brings back every historical snapshot, possibly 3000+ entries per wallet, and will time out or exceed token limits. For that reason Claude is instructed to avoid the sub-field by `tres-asset-balance-validation`, a skill in the TRES Finance plugin for Claude Code.